In the GitHub workflows of the Claude Agent SDK for Python, a tool call that requires permission and falls outside a step's allowed tools has to pass Claude Code's safety review before it runs. CLAUDE.md in anthropics/claude-agent-sdk-python pairs this with limiting a job's tools to those it needs and retaining any existing `--disallowedTools` list. The behavior comes from auto permission mode. Each step using `anthropics/claude-code-action`, or a local action that takes a `claude_args` input, enables it by putting `--permission-mode auto` in `claude_args`.